# How to turn on Background mode for computer use on a Mac

Background mode lets Claude operate apps on your Mac in Claude Cowork and Claude Code without occupying your screen. Claude opens apps, clicks, and types, and you carry on in a different window. Anthropic released it in beta on September 2, 2026. These steps reflect the conditions at that launch.

1. **Check your account.** The beta is for individual accounts on the Pro and Max plans.
2. **Check your app.** Background mode is offered in the Claude Desktop app on macOS.
3. **See whether you were already switched.** If you were using computer use on macOS 15 or later when the feature launched, you were moved to Background mode and have nothing to turn on.
4. **Otherwise, enable it yourself.** In the Claude Desktop app, go to Settings > General > Computer use and turn it on. The computer use settings show Background alongside Full control.
5. **Pick a suitable task.** Anthropic says that Background mode is for tasks that don't have a connector. Its two examples are an internal dashboard and a legacy portal.

Suppose that a Max subscriber needs Claude to work through a legacy portal for which no connector exists. After confirming that Background is selected in the settings, the subscriber gives Claude the task in Claude Cowork and turns to another window, while Claude does the clicking and typing in the background.